# Specification: a header validator for outgoing Claude API requests

A team that sends raw HTTP to `https://api.anthropic.com` can check each request that calls Claude before it leaves the process. This specification lists the rules for such a validator.

| Rule | Condition that fails the check |
| --- | --- |
| H1 | `anthropic-version` is absent. The value is an API version, for example `2026-10-21`. |
| H2 | `content-type` is absent or is not `application/json`. |
| H3 | Neither `Authorization` nor `x-api-key` is present. |
| H4 | `x-api-key` holds an access token. Only a Developer API key may go there. |
| H5 | The credential is a Developer API key scoped to the organization and `anthropic-workspace-id` is absent. |

The validator must not flag a missing `x-api-key`. That header is a legacy fallback for `Authorization` and is never required. It must also accept both kinds of credential after `Bearer`, because `Authorization` takes an access token or a Developer API key.

This header set passes all five rules with an organization-scoped key:

```http
Authorization: Bearer <Developer API key>
anthropic-workspace-id: wrkspc_01AbCdEfGhJkLmNpQrStUvWx
anthropic-version: 2026-10-21
content-type: application/json
```

The next set fails H2. Setting `x-api-key` excuses a missing `Authorization` header and nothing else:

```http
x-api-key: <Developer API key>
anthropic-version: 2026-10-21
```

For code that uses one of Anthropic's client SDKs, the SDK sends the authentication, version and content-type headers itself. Rule H5 still applies there. With an organization-scoped Developer API key, the developer passes `anthropic-workspace-id`, set to the ID of the workspace the request runs in.